**System prompt or user message for the contract?**

*Python SDK. Does the agreement text go in `system`? And how do I get the summary string out of the response?*

In Anthropic's legal summarization guide, `system` holds only the role: a legal analyst specializing in real estate law. The instructions and the document share one user message. The function `summarize_document(text, details_to_extract, model="claude-opus-5-6", max_tokens=16000)` builds that message as `prompt`, then does this:

```python
response = client.messages.create(
    model=model,
    max_tokens=max_tokens,
    system="You are a legal analyst specializing in real estate law, known for highly accurate and detailed summaries of sublease agreements.",
    messages=[
        {"role": "user", "content": prompt},
    ],
)

return next(block.text for block in response.content if block.type == "text")
```

Here `client` is `anthropic.Anthropic()`, and the default model is Claude Opus 5.6. The last line returns the text of the first block in `response.content` whose type is `"text"`.